When tuning the performance of a Zoom Meeting SDK integration in the browser, one item to verify is that SharedArrayBuffer / cross-origin isolation has been set up in the cases where it is required. The partner-built Zoom plugin in the anthropics/knowledge-work-plugins GitHub repository lists this under "General Levers" in its Meeting SDK web performance and CPU reference, and the file it cites for more on the topic is `sharedarraybuffer-gallery-view.md`.